**Design note: managing per-user secrets for Claude Managed Agents in a Go service**

Our service runs Managed Agents sessions for many users. This note records how it handles secrets with the Go SDK's `client.Beta` methods. A vault stores credentials for MCP servers, and a session resource is something mounted into a session, such as a GitHub repository.

**Setup.** Each user gets a vault from `client.Beta.Vaults.New` with `anthropic.BetaVaultNewParams`. We set the plain-string `DisplayName` to the user's name, such as "Alice", and record our own ID in the string map `Metadata`, as in `map[string]string{"external_user_id": "usr_abc123"}`. When adding an MCP OAuth credential, we provide the client secret used for refreshing inside its `Refresh` block:

```go
TokenEndpointAuth: anthropic.BetaManagedAgentsMCPOAuthRefreshParamsTokenEndpointAuthUnion{
    OfClientSecretPost: &anthropic.BetaManagedAgentsTokenEndpointAuthPostParam{
        ClientSecret: "abc123...",
    },
},
```

**Rotation.** Two update calls exist, and they share a shape: the ID of the item being changed is positional, and the ID of its parent is a params field.

- For a vault credential, for example after a token refresh, `client.Beta.Vaults.Credentials.Update` takes `credential.ID`. Its `anthropic.BetaVaultCredentialUpdateParams` carries `VaultID` and an `Auth` union using `OfMCPOAuth`.
- For a mounted repository, `client.Beta.Sessions.Resources.Update` takes the resource ID. Its `anthropic.BetaSessionResourceUpdateParams` carries `SessionID` and the new `AuthorizationToken`.

Token typing differs between them. In `anthropic.BetaManagedAgentsMCPOAuthUpdateParams`, `AccessToken` is wrapped with `anthropic.String`, `ExpiresAt` with `anthropic.Time`, and the `RefreshToken` inside `anthropic.BetaManagedAgentsMCPOAuthRefreshUpdateParams` with `anthropic.String`. Those same OAuth tokens were bare strings at creation. The repository token stays a bare string on update.

**Retirement.** When a user leaves, we archive the vault with `client.Beta.Vaults.Archive(ctx, vault.ID, anthropic.BetaVaultArchiveParams{})`.